Switching the material on a quoted job touches several things at once: the price is new and carries a new date, the scrap allowance is new, and the routing may have to change as well. Changing the quantity has a different effect, since setup is amortized again over the new number of parts. These consequences are the reasons the Claude for Manufacturing `quote-build` skill gives for re-running the affected buildup lines instead of adjusting a total.